Showing a chart, a searchable picker, a live dashboard or a visual preview inside a conversation takes more than a plain Model Context Protocol server: it takes UI resources, which are interactive widgets rendered in chat. According to the `build-mcp-server` skill in Anthropic's mcp-server-dev plugin, a single build of this kind displays in Claude and in ChatGPT. The usual deployment is a remote HTTP server, although a bundled local MCPB package is possible when the widget has to control an app on the user's machine. The skill's name for a server with these widgets is an MCP app.